# What contextual embeddings achieve, and where keyword search helps

Retrieval Augmented Generation (RAG) splits documents into chunks, retrieves the most relevant ones and passes them to Claude. A chunk on its own can lack context, so contextual embeddings add a short situating description to each chunk before embedding it.

The Claude Cookbook's contextual retrieval guide (September 13, 2024) measured this technique on 248 queries over codebases. Its metric, Pass@k, checks whether the known correct ("golden") result appears among the first k retrieved.

| Metric | Contextual embeddings alone |
|---|---|
| Pass@5 | 88.12% |
| Pass@10 | 92.34% |
| Pass@20 | 94.29% |

At k=10, the baseline had scored about 87%, so context raised it to 92%. The guide reported roughly 30-40% fewer retrieval failures at every k value tested. The gain was strongest at Pass@5, which suggests that contextualized chunks are placed higher in the ranking when relevant, beyond simply being found more often.

Embeddings still have a blind spot. Semantic search handles conceptual similarity and paraphrase well but can overlook an exact keyword match. The guide's next step, Contextual BM25, is a hybrid that pairs semantic search with keyword search to cut failures further.

BM25 is a probabilistic function for ranking text by keyword relevance. It improves on TF-IDF by taking document length and term saturation into account, and production search engines, Elasticsearch among them, use it widely. Its strengths are exact terminology, function names and specific phrases. It has no semantic understanding, which is the part that the embedding side of the hybrid supplies.